Reaching 100% syntactically correct code on multiple datasets was a result that JetBrains had not seen with any previous model. The company got it after implementing Claude, in a version its case study leaves unnamed, for in-editor code generation. The person who reported this, and who also said that Claude consistently outperformed other models in JetBrains' coding applications, was the company's AI Director, Vladislav Tankov.